**Old nonces after a dispatcher restart**

A nonce issued before a restart stops working once the dispatcher comes back up. In self-hosted sandboxes for Claude Managed Agents on the GKE add-on, the nonce is a random per-sandbox value that identifies a sandbox pod when it asks for work. Sandboxes that outlived the restart get no work until they have received a fresh nonce or have been replaced. The cause is that `cma-dispatcher` holds nonces only in memory.